Wei, a support team lead, is working through the Claude Academy course on Claude Tag. He has posted a message handing Claude responsibility for a stream of escalation decisions, and an hour later he is refreshing the channel, unsure whether he has finished the exercise.

The exercise on handing over one ongoing job is itself ongoing, and its first check comes after a few days. The handover counts as done when three things are true:

- The ownership message, which states the goal, what Claude owns and which decisions to check on, is posted in the channel.
- Claude has acted on that message once without being asked.
- Claude has brought the person one decision instead of making it.

Wei has met only the first condition. He returns in a few days to look for one unprompted action and one decision that Claude passed to him.